`client.beta.deployment_runs.retrieve(run_id)` in the Python SDK fetches a single deployment run, the record of one trigger attempt of a Claude Managed Agents deployment (beta header `managed-agents-2026-04-01`). The raw HTTP equivalent is `GET /v1/deployment_runs/{deployment_run_id}`. One place to obtain the ID is a `deployment_run.*` webhook event, which carries it as `data.deployment_run_id`.

```python
run = client.beta.deployment_runs.retrieve(run_id)
```